Totals drawn only from connected ad platforms leave out money spent elsewhere, such as TV, radio, print, influencer, affiliate and retail media spend. Revenue, leads and plans can also sit outside those platforms. To make totals in Whatagraph cover the whole budget, the Whatagraph Marketing plugin for Claude includes an item that brings this outside data into Whatagraph, and its name is add-missing-data.